**Can I generate Bedrock tokens for Claude from code instead of clicking around?**

*I'd like a script to mint a fresh token before each batch of calls. Does AWS offer a library, and does it cover both token types?*

For short-term tokens, yes: AWS provides token generator libraries, and you can use one to create a short-term Amazon Bedrock bearer token, valid for up to 12 hours or until the generating AWS session ends, whichever is sooner. The Amazon Bedrock console can generate either type, short-term or long-term. Instructions are under API keys in the Amazon Bedrock User Guide, since AWS calls these tokens API keys. Either type can then authenticate calls to Claude in Amazon Bedrock, given the required IAM permissions.